`service_tiers[]` filters the Claude API's legacy Messages usage report (`GET /v1/organizations/usage_report/messages`) by service tier, and the `service_tier` response field names the tier used. Both take one of six values: `"batch"`, `"flex"`, `"flex_discount"`, `"priority"`, `"priority_on_demand"` and `"standard"`. A separate pair, the `speeds[]` filter and the `speed` field, takes `"standard"` or `"fast"`. Each response field is `null` unless the report is grouped by it.

```bash
curl -G https://api.anthropic.com/v1/organizations/usage_report/messages \
    -H 'anthropic-version: 2026-10-21' \
    -H "Authorization: Bearer $ANTHROPIC_API_KEY" \
    -d 'starting_at=2025-08-01T00:00:00Z' \
    -d 'service_tiers[]=batch'
```